**Is usage reporting broken, or only partly there?**

*A teammate says token usage doesn't come back at all when you hit Claude with the OpenAI client. True?*

Your teammate is mistaken about the totals. When an OpenAI SDK is pointed at the Claude API, Anthropic's compatibility layer fully supports three counts: `usage.prompt_tokens`, `usage.completion_tokens` and `usage.total_tokens`. What stays empty, on every response, is the pair of detail fields: `usage.prompt_tokens_details` and `usage.completion_tokens_details`. Someone looking only at those could conclude that usage was missing.

This Python example prints the counts you can rely on:

```python
# client: an OpenAI client with base_url="https://api.anthropic.com/v1/"
response = client.chat.completions.create(
    model="claude-sonnet-4-6",
    messages=[{"role": "user", "content": "Who are you?"}],
)

print(response.usage.prompt_tokens)
print(response.usage.completion_tokens)
print(response.usage.total_tokens)
```